**One keypress can stop Claude's pull request work**

No confirmation appears, so you can unintentionally end the watch that Claude Code's `/ship` or `/steward` runs. The watch is the work in which Claude keeps checking your pull request and pushing fixes. In the Desktop app, stopping Claude can end it. In a terminal, a single keypress can do it, whether Claude is busy or you are sitting at the prompt. The two keys to be careful with are `Esc` and `Ctrl+C`.